**New postdoc here, working through the scientific-problem-selection skill. How do I know I've finished Decision Tree Planning, and what should I have in hand?**

Decision Tree Planning (Skill 5) in the Bio-Research plugin's scientific-problem-selection workflow has four deliverables: a visual decision tree, decision criteria at each branch, a schedule for Level 2 evaluations, and a protocol for course correction. Its checkpoint question is "Have you planned for regular strategic evaluation, not just execution?" A plan that lists only the work to be executed, with no regular strategic evaluation built in, does not meet that checkpoint.